Grace, a desktop administrator at a property-management company, switched Auto mode off and assumed that the provider would no longer be asked to vet anything Claude does. That assumption doesn't hold for Claude Desktop on 3P with Google Cloud's Agent Platform at version 19.39161.1 or later. There, a session in the Claude tab in **Manual** mode asks the inference provider to review Claude's shell commands and the sub-agents that Claude starts, even where `autoModeEnabled` is `false`.

The review also covers a scheduled task's runs and a chat where advanced file analysis is on. Each request of such a session describes the session to the provider, with details such as folder paths and a user name. Grace can stop searching for a switch, since no Claude Desktop setting turns this review off.